**I maintain an MCP server and care about verifying behavior against the spec. Is testing part of what the Tasks and Events group has committed to, or only writing proposals?**

Testing is part of it. Conformance test coverage for the new primitives is one of the five success criteria in the charter of the Model Context Protocol (MCP) Tasks and Events Working Group. It sits beside specification goals, such as an accepted SEP for the trigger/callback mechanism, and beside reference implementations in at least two Tier-1 SDKs. The charter states the coverage as a goal and attaches no date to it.